**Init/config and other events when embedding Zoom Contact Center**

A request and response pair of events, `zcc-init-config-request` and `zcc-init-config-response`, covers init/config in one Zoom Contact Center web surface. That same surface also includes engagement and channel events, request/response patterns for contact search, and events for resize and interaction. Together these form the Smart Embed event surface, according to the Contact Center Web Reference Map in the Zoom plugin for Claude from Anthropic's knowledge-work-plugins repository. The map points to Zoom's primary Smart Embed documentation at https://developers.zoom.us/docs/contact-center/smart-embed/.

```
zcc-init-config-request
zcc-init-config-response
```